**When Claude uses a Needs approval tool without asking**

A connector tool marked **Needs approval** does not always produce a question from Claude. If the conversation is in **Auto**, which new conversations can start in, Claude can go ahead unless an automated check judges the action risky or, on Team and Enterprise plans, the tool can make changes and an admin hasn't allowed it. Switching to **Manual** makes Claude ask first. Either choice covers the entire conversation and is worth checking at the outset. Where the message box offers this setting, it is the permission mode.